A clinic student reading a citation such as CCP § 337 or FRCP 12(a) in the legal-clinic plugin's California deadline ranges should not treat it as confirmed. Anthropic's file of plausibility bands, its rough windows for deadlines, makes one exception: citations that the supervisor has swapped for a source retrieved through a connector or provided by a user. All other citations in the file carry the label `[model knowledge — verify]`.